`MockHttpClient` is the mock client that the `test-util` Cargo feature adds to the Anthropic Rust SDK, which is in beta. Enable the feature with `cargo add anthropic --features test-util`, then import the type from `anthropic::transport::mock`. You queue responses on the mock, and it records the requests that your code sends so that you can check them:

```rust
let api = MockHttpClient::new();
api.push_message(Message::mock("Done"));

let params = MessageCreateParams::builder()
    .model(Model::ClaudeOpus5_6)
    .max_tokens(1024)
    .messages([MessageParam::user("Hello, Claude")])
    .build();
let message = api.client().messages().create(params).await?;
assert_eq!(message.text(), "Done");
```